Which Fable or Mythos model can summarize a conversation on request when the application runs on Google Cloud or on Anthropic-hosted Microsoft Foundry? In each family, versions 5.2, 5.1 and 5 qualify: Claude Fable 5.2, 5.1 and 5, and Claude Mythos 5.2, 5.1 and 5. The exception is Claude Mythos Preview, which is missing from the list for Claude Models on Google Cloud (both Anthropic managed and Google managed) and Microsoft Foundry (hosted on Anthropic). The capability is on-demand compaction, currently in beta on the Messages API.